To redirect test traffic, an engineer on a bike-share repair-ticket summarizer exports `ANTHROPIC_BASE_URL` and swaps in another `ANTHROPIC_API_KEY`. The Python service restarts and behaves exactly as it did before.

The service uses `AnthropicGoogleCloud`, the beta client for Claude Models on Google Cloud (Anthropic managed), which is the Anthropic-operated Claude API reached through a Google Cloud project. The SDK clients for this platform ignore `ANTHROPIC_API_KEY`, `ANTHROPIC_AUTH_TOKEN` and `ANTHROPIC_BASE_URL`. Their token comes from Google's Application Default Credentials, and they build the endpoint from variables of their own: `ANTHROPIC_GOOGLE_CLOUD_PROJECT`, `ANTHROPIC_GOOGLE_CLOUD_WORKSPACE_ID` and `ANTHROPIC_GOOGLE_CLOUD_LOCATION`, which should stay at its default, `global`. The base URL setting for this platform is `ANTHROPIC_GOOGLE_CLOUD_BASE_URL`.

The `ant` command-line tool behaves differently. There, a leftover `ANTHROPIC_API_KEY` or `ANTHROPIC_AUTH_TOKEN` outranks the Google Cloud settings, so both should be unset.